**FAQ: starting and stopping a Claude Managed Agents stream from Go**

The answers apply to the beta session events API in the Anthropic Go SDK.

*In what sequence do the calls go?*
There are five steps: open with `client.Beta.Sessions.Events.StreamEvents`, `defer stream.Close()`, deliver the user message with `client.Beta.Sessions.Events.Send`, iterate with `stream.Next()`, and inspect `stream.Err()`.

*Can the message be sent first?*
It should not be. The stream delivers only events that happen after it is open, so whatever occurs between an early send and a late open is absent from it.

*Which events tell the loop to stop?*
Two do. `anthropic.BetaManagedAgentsSessionStatusTerminatedEvent` always stops it. `anthropic.BetaManagedAgentsSessionStatusIdleEvent` stops it unless `event.StopReason.Type` is `"requires_action"`.

*Is a session error a third one?*
No. On `anthropic.BetaManagedAgentsSessionErrorEvent`, show `event.Error.Message` and carry on, because the session may still have work open.

*I wrote `break` in the terminated case and the loop went on. Why?*
That `break` ended the `AsAny()` type switch and nothing more. Label the loop and break to the label:

```go
events:
for stream.Next() {
    switch event := stream.Current().AsAny().(type) {
    case anthropic.BetaManagedAgentsSessionErrorEvent:
        fmt.Printf("\n[Error: %s]\n", event.Error.Message)
    case anthropic.BetaManagedAgentsSessionStatusIdleEvent:
        if event.StopReason.Type != "requires_action" {
            break events
        }
    case anthropic.BetaManagedAgentsSessionStatusTerminatedEvent:
        break events
    }
}
if err := stream.Err(); err != nil {
    panic(err)
}
```

*Is that fragment a full loop?*
It shows the exit logic only. Printing the agent's messages and answering paused tool calls belong in the same loop.